Two minutes ago an engineer at a sports-recap generator restored Anthropic's access to the company's encryption key, yet Claude calls still return a key error. One teammate wants to redo the change; another wants to sit tight until Anthropic announces that things are healthy.

Neither step is called for yet. On the Claude API, a `cmek_key` error can last a few minutes after a customer-managed encryption key (CMEK) is fixed. And `external_key.recovered`, the organization webhook event (beta) that the second teammate has in mind, might not arrive.

The way to confirm a fix is to repeat the checks. Validate the key with an Admin API key or an `org:admin` token:

```
POST /v1/organizations/external_keys/{external_key_id}/validate
```

Then list workspaces with `include_default=true`, find those with the key's ID in `external_key_id`, and send a Messages API request in each one.